To inspect a virtual background in the Zoom Video SDK for Windows, an app has four getters. The image's path comes from `getImageFilePath()` and its name from `getImageName()`, both as `const zchar_t*`. `getType()` returns a `ZoomVideoSDKVirtualBackgroundDataType`, and `isSelected()` returns a `bool` for selection state. The interface exposing them is called `IVirtualBackgroundItem` in the Windows API reference of the Zoom plugin.